# Decision guide: prompts, tokens and limits with Claude Skills

Claude Skills is a beta of the Claude API (`skills-2025-10-02`) that creates files such as PDFs, and it is reached in the Anthropic Python SDK through `client.beta.messages.create()`. The advice here comes from the October 2025 Claude Cookbook Skills introduction, which defaults to `claude-sonnet-4-6`.

**Should the prompt be one line or detailed?** The `pdf` skill accepts both. For quick generation, a line like "Create a professional invoice PDF for $500 consulting services" will do. When exact content matters, list it, as with a receipt's items, subtotal, tax and total. The cookbook's receipt is kept simple on purpose, to ensure clean formatting.

**What lowers token use?** Four measures apply:

- Be specific, since clear instructions mean fewer iterations.
- Set `"version": "latest"` on Anthropic skills, which is automatically optimized.
- Ask for multiple files in a single conversation when possible.
- For follow-up requests, reuse the container by way of the `container.id` from an earlier response, so that skills are not loaded again.

**Is the prompt at fault when no file comes back?** It may be, if the task does not actually call for creating a file. Before rewriting it, confirm that the code execution tool, `{"type": "code_execution_20250825", "name": "code_execution"}`, is in the request. Then check the response content for evidence that the skill loaded, and read the response text for error messages.

**What if requests hit a rate limit?** Implement exponential backoff, which lengthens the pause between successive retries. For jobs that involve multiple files, use batch processing. When higher limits are needed, consider moving up an API tier.